Upgrading the Zoom Video SDK for Linux can alter the event interface that an application implements. The video-sdk/linux skill in the Zoom plugin (anthropics/knowledge-work-plugins) names three kinds of change to `IZoomVideoSDKDelegate` across versions: callbacks get added, existing callbacks may disappear, and signatures may differ. Its instruction for any move to another SDK version is always to look at `zoom_video_sdk_delegate_interface.h`.